The Anthropic Terraform provider's `anthropic_beta_external_storage`, which represents a storage bucket in an organization's own cloud account, depends on two things. First, it needs an organization-level credential. Second, Anthropic has to have enabled External Storage for the organization. Where the feature has not been enabled, the API responds with a 404.